`builtinBrowserBlockedDomains` keeps Claude off the sites that an administrator adds to it, which matters for a change in Claude Desktop v20.3155.1 (2026-12-24). In third-party (3P) deployments where `builtinBrowserEnabled` is `true`, tasks gained a fallback: when no connector can do a step, Opus, Sonnet, and Haiku 5.5 and later do that step on the app's site in the built-in browser.